# Timeline: one Deal Desk session from creation to deletion

This sequence follows a single Claude Managed Agents session through Deal Desk, the workshop app in Anthropic's cwc-workshops repository, once its route handlers have been filled in.

**Creation.** The "New Session" modal POSTs to `app/api/sessions/route.ts`. There `client.beta.sessions.create()` (TODO 2) wires up the agent, the sandboxed environment, and the memory and file mounts. With the MCP toggle on, it also passes `vault_ids: [ids.vault]` so the session has the vault of MCP credentials.

**Listing.** The left rail polls the `GET` handler in the same file (TODO 1), which runs `client.beta.sessions.list({ limit: 30 })` and sends back `page.data` as JSON.

**Streaming.** The chat panel opens an `EventSource` on `app/api/stream/[id]/route.ts` (TODO 5). That route pairs `client.beta.sessions.events.list()` with `.stream()` in a fixed order: it opens the live tail, backfills from history, writes `READY`, and then tails.

**Monitoring.** Once a message has been sent, the right rail can show the session as `running`. It polls `client.beta.sessions.retrieve(id)` (TODO 4) for status, agent config, tools and outcome evaluations.

**A pause for approval.** When a tool has the `always_ask` permission policy, calling it pauses the run and the UI shows Allow / Deny buttons. The pause is resolved by `app/api/confirm/[id]/route.ts` (TODO 6), which sends a `user.tool_confirmation` event through `client.beta.sessions.events.send()`.

**Deletion.** The Delete button, after a confirm step, triggers `client.beta.sessions.delete(id)` (TODO 7). Retrieval and deletion share one file, `app/api/session/[id]/route.ts`.